**If I filter down to a single project, surely the date range can be longer than a month?**

Filtering doesn't extend it. A Usage and Cost Analytics API request grouped by project, by project tag or by both covers at most 31 days. The same ceiling holds when you add a project or project tag filter, when you set `time_bucket_width` to `1d` for daily rows, and when you send the request to the usage endpoint for token usage.

For a longer period, such as a full year of one project's history, send one request per calendar month and combine the results. Shorter time buckets and other dimensions have separate limits, so check those before changing the request further. These reports are in beta for Claude Enterprise organizations with access to project tags.